**Q: I heard Claude Managed Agents went GA. What's its status, which platforms have it, and how long are transcripts kept?**

It is in beta, not generally available. Claude Managed Agents, including the prebuilt workers that serve a `self_hosted` environment, is a beta feature on two platforms: the Claude API and Claude Platform on AWS. The beta header is `managed-agents-2026-04-01`.

Sessions are stateful resources, and their transcripts persist until you delete them. The feature is not eligible for ZDR (zero data retention), with one exception: self-hosted Managed Agents under Legacy ZDR.